A freelance web developer, Sam, inherited a client's JavaScript project with aging packages, long-open issues and setup examples nobody has tried lately. He wants a recurring list of chores for an automated helper to go through.

The weekly maintenance workflow in the Claude Code Action solutions guide (`docs/solutions.md` in `anthropics/claude-code-action`) supplies one. Claude Code Action runs Claude Code from GitHub workflows, and this example's `prompt` asks Claude for five checks:

```yaml
prompt: |
  REPO: ${{ github.repository }}

  Perform weekly repository maintenance:

  1. Check for outdated dependencies in package.json
  2. Scan for security vulnerabilities using `npm audit`
  3. Review open issues older than 90 days
  4. Check for TODO comments in recent commits
  5. Verify README.md examples still work
```

The list matches Sam's worries: dependencies, vulnerabilities, issues past 90 days, recent TODO comments and the README examples. The example is scheduled for every Sunday at midnight.